The dcf-model skill, part of Anthropic's anthropics/financial-services repository, builds discounted cash flow (DCF) valuation models in Excel and lists four terminal value mistakes. One is a terminal value that exceeds 80% of enterprise value, which the skill says suggests over-reliance on that figure. It also flags using the wrong growth method (perpetuity versus exit multiple), terminal margins that are inconsistent with steady-state assumptions, and applying the wrong discount period to the terminal value.